Before each Monday standup, a developer at a board game marketplace wants two printouts about the agent that tidies seller listings overnight: the full history of attempts, and only the attempts that went wrong.

The overnight job is a scheduled deployment in Claude Managed Agents (beta), and every attempt to start a session is stored as a deployment run. The Python SDK lists them by deployment ID. Successful runs have a `session_id`, and failed ones have an `error`, so one expression covers both cases:

```python
for run in client.beta.deployment_runs.list(
    deployment_id=deployment.id,
):
    print(run.created_at, run.session_id or run.error.type)
```

For the second printout, `has_error=True` narrows the list to failures, with no client-side filtering needed:

```python
for run in client.beta.deployment_runs.list(
    deployment_id=deployment.id,
    has_error=True,
):
    print(run.created_at, run.error.type, run.error.message)
```

These errors explain why a session could not be created. What happens inside a started session is followed through its session events.